Team-level trends rather than individual outreach are the intended focus when Claude, working through the partner-built Common Room plugin, produces outputs for a Manager, Director or VP. A Customer Success Manager (CSM) should instead get outputs centered on health, retention, expansion and champion engagement. Which framing applies depends on the signed-in user's Persona in Common Room, according to the plugin's guide to the `Me` object.